# One Memory for Claude Chat and Claude Cowork

Claude's memory is the set of topics Claude keeps about a user from one conversation to the next. On August 25, 2026, Anthropic announced that the memory used in chat had become the same memory used in Claude Cowork, the product to which a user hands tasks such as drafting an update or building a document. From that date, Claude starts from what it already knows about the user wherever the user works with it.

The sharing runs in both directions. When Cowork runs a task in the cloud, it has what Claude remembers from the user's chats, and what comes up during Cowork work carries back to chat. Anthropic describes the result as "less re-explaining and more picking up where you left off."

One of Anthropic's examples concerns team metrics. A user explains once, in chat, how their team defines its metrics. Every quarterly business review deck that Cowork builds after that uses those definitions, and the user does not have to brief it again.

The same announcement changed when memory is written. Claude now adds topics while the user chats, instead of summarizing a conversation after it ends. If a user mentions that a project deadline moved to September, the next conversation already knows this, and the user never has to say "remember this." A user can pause memory or reset it at any time.